**The optional cpt_codes connector**

`cpt_codes` is an optional connector for the `procedure-coding` skill in Anthropic's Claude for Healthcare plugin. The skill uses it for CPT (Current Procedural Terminology) coding if one is configured. The skill's README names two tools for it:

```
cpt_search_codes
cpt_lookup_code
```

Its optional status sets it apart from the `hcpcs_codes` connector, which the same skill requires for HCPCS Level II coding.